A model gateway that refuses streamed calls blocks all turns on a self-hosted Claude Managed Agents server for as long as streaming stays on. The preferred fix is on the gateway side: make it accept those calls. Disabling streaming is reserved for a gateway that can't be changed that way. It requires raising gateway and proxy read timeouts to match `limits.model_call_timeout`, using the `gateway` provider, and setting `inference.gateway.streaming` to `false`.